**Q: I'd like a different install level for each plugin in a marketplace we allow in Claude Desktop. Is that possible?**

Yes. In Claude Desktop v20.3155.1 (2026-12-24), `installationPreference` in the `allowedPluginMarketplaces` managed key gained the value `by_plugin`. With that value, `plugins` sets a level for each plugin, and `*` covers all the others.

Three warnings came with the release:

- All devices should be updated first. An older version adds no plugins from a `by_plugin` entry, though it keeps those that it already has.
- Claude Code in a terminal didn't yet read such an entry.
- Using `by_plugin` in a Claude apps gateway's `gateway.yaml` stopped the gateway from starting, so it wasn't to be used there yet.